A help desk technician gets a ticket from an accountant: something Claude tried in Excel failed. He searches the company's log platform for phrases from the accountant's prompt and for the wording of the error, and the add-in's warning and error entries match neither.

The entries he is searching are Claude for M365 diagnostic log records, which the add-in sends to a custom OpenTelemetry collector when it logs a warning or an error. The body of each one is a fixed message written into the add-in's code. It does not come from the conversation, from the document, or from an error message. A tool call that fails in the main conversation, for example, produces a record whose body is `tool_execution_failed`. Searching for that string is the useful query. Failures the add-in expects, such as a change the user declined, do not produce that record, so some incidents will not turn up.